Attorney review before sending is one of four things a user is asked to confirm ahead of releasing a DMCA counter-notice. The others are that a §512 notice rather than a terms-of-service action caused the removal, that the user believes in good faith it was a mistake or misidentification, and that budget, counsel and risk tolerance are in place for a federal suit in the claimant's district. These confirmations belong to the loud gate, the pre-delivery checkpoint in counter mode of the ip-legal takedown skill in Anthropic's claude-for-legal repository.